Deprecation and retirement are scheduled separately for every Claude model ID. The rule covers both ID styles. A dated ID such as `claude-haiku-4-5-20251001` has a distinct schedule, and so does a dateless ID such as `claude-sonnet-5`. Leaving the date out of an ID, as the Claude 4.6 generation and later do, does not exempt that ID from having a deprecation and retirement schedule.